`/pre-meeting`, the meeting-prep skill in Anthropic's Claude for Financial Advisors plugin, lists four things that do not amount to agreement to save a portfolio in the analytics platform (for example BlackRock Advisor Center). They are asking for the prep itself, a "go ahead" given before the request that doesn't mention saving, asking for risk or stress figures before being told they need a save, and a standing instruction in the advisor's settings. In each of these cases the skill tells Claude to ask for the save.